**Q: When I grade Claude's generated code for syntax, should a near miss get partial credit, like a 7 for one missing bracket?**

Not in this style of code-based grading, where program code checks the outputs of a Claude prompt evaluation. Scoring is all or nothing. Output that parses successfully earns a perfect 10, and output that makes the parser fail with an error earns 0. One missing bracket that breaks parsing therefore scores 0, the same as any other parse failure.

You also don't use a single catch-all checker. Each format type gets a validation function of its own: one for JSON, one for Python, and one for regular expressions. All three follow the same 10-or-0 rule.